**Q: Is adding a system message partway through a Claude API conversation compatible with ZDR?**

Yes. Mid-conversation system messages are eligible for zero data retention (ZDR), with one condition: restrictions apply to Covered Models. The eligibility therefore isn't unconditional, and you should check those restrictions if the model you call is a Covered Model.

The feature in question is the Messages API's ability to accept a message with `role: "system"` inside the `messages` array, sent to `/v1/messages` on a supported model such as Claude Opus 5.5. These messages go through the standard inference path, and nothing is stored server-side after the response.